It can be tempting for an app owner to watch a linked customer's numbers on the Claude Console's User profiles page and block them once a self-chosen threshold is reached. In the Claude Platform OAuth beta, those usage figures shouldn't be used that way, and a request can take a few hours to show up in them. Limiting a linked customer's usage is the job of spend caps, which belong to the customer.